**Upgrading from Claude Fable 5 to Claude Fable 5.1 soon. Will the platforms with classifier refusals change under me?**

The set stays the same. Claude Fable 5 and Claude Fable 5.1 are both listed for Messages API classifier refusals on Amazon Bedrock, Amazon Bedrock (bedrock-runtime), Claude Platform on AWS, Claude Models on Google Cloud and Microsoft Foundry (hosted on Anthropic). One platform omits them both: Microsoft Foundry (hosted on Azure). A classifier refusal happens when a safety classifier declines the request. The HTTP status is still 200, so with either model your code should check whether `stop_reason` is `refusal` before it reads the content.